**Header and footer of the short Operations page**

The header of the short Operations page, produced by the morning-plant-pulse skill in the Claude for Manufacturing plugin, shows the site, the production day and the generated time. It also carries this line, with the run date filled in: "Generated from the morning-plant-pulse run of <date>. Read-only, nothing written to any system." The footer, the last of the page's nine parts, says where the figures live, gives their row counts, and carries the placement line.